Python 3.8 is the lowest version a developer can use to work through Anthropic's notebooks on Claude's Skills feature, and higher versions also qualify. Two more things must be in place beforehand: JupyterLab or Jupyter Notebook, and an Anthropic API key from console.anthropic.com. Together these form the prerequisite list in the quick start of the Claude Skills Cookbook.